**Team wants an eleventh MCP tunnel. claude.ai: "Limit of 10 tunnels reached". Options?**

You have two. Ask your Anthropic account team about the limit, or remove a tunnel that your Claude Enterprise organization doesn't use. Treat removal carefully: removing a tunnel archives it, and archiving is permanent. Do it together with the person who runs that tunnel's stack. An Owner may see the wording "This organization already has the maximum number of tunnels it may create" instead, and the same two options apply to that message.